**A contractor's project ended and I'd like her Claude Enterprise cap back to "normal". After I remove her custom limit, what number applies?**

Whatever she inherits. Calling `DELETE /v1/organizations/spend_limits/{spend_limit_id}` in the Spend Limits API clears the per-user override (her individual cap), and she falls back to her group, seat-tier or organization default.

Check that one of those defaults exists first. When none of the three levels has a default, removing the override leaves her with unlimited spend. Those defaults are set in claude.ai Organization settings and can't be written through the API. The delete needs an Enterprise Admin API key with `write:spend_limits`. Afterward, `GET /v1/organizations/spend_limits/effective` (scope `read:spend_limits`) shows the cap she ended up with, where a `null` amount means unlimited.